# Version reference: access between chats and tasks in Claude Desktop on 3P

In Claude Desktop on third-party (3P), Claude reads a user's other sessions with a search or a list of tasks. Several behaviors depend on the app version.

**19.56994.0 or later.** A user can turn off **Search and reference chats** under **Settings > Your Claude**, stopping both the search and the list of tasks in their own chats and tasks. Administrators leave this choice to users by listing none of `mcp__session_info__list_sessions`, `mcp__session_info__read_transcript`, and `mcp__session_info__conversation_search` in `disabledBuiltinTools`.

**20.3155.0 or later.**

- A chat can find, open, and change live artifacts, designs, and slide decks from other sessions on the device, as a task can. Most changes need no approval; Claude asks first in cases such as a live artifact that can use connectors. The user's toggle doesn't cover this. In earlier versions, a chat reaches only its own artifacts.
- The search skips a chat or task where a safety check blocked Claude's reply, unless another attempt got past the block.

**20.10192.0 or later.**

- Users can request a link to a chat or task that the search found. A click opens it in Claude Desktop.
- Claude can't use the list of tasks from a task without memory. This adds to the rule that Claude can't search from a task or chat without memory, although other chats and tasks can find such a session.

**20.12914.0 or later.** From a thread (a task that a project chat started), Claude can read the project chat and its other threads, even after the user turns the toggle off.